Claude in Xcode provides code completion, debugging and refactoring in Xcode, Apple's IDE (integrated development environment). It is one of the developer tools that a Claude Enterprise administrator can point engineering teams toward. Another is Claude in Microsoft Foundry, which serves a different purpose by giving access to Claude models through Microsoft Foundry.